Tomoko, an analyst at a publishing house, is designing a database table for her organization's Claude token history. She needs to know what one record holds before she names the columns.

Get Token Usage By Dimension, the Claude API's beta endpoint at `GET /v1/organizations/analytics/usage`, returns its rows in a `data` array. Every row has four fields:

- `starting_at`: the inclusive start of the period the row covers
- `ending_at`: the end of that period
- `group`: the row's dimension values, such as `model` or `workspace_id`
- `usage`: the row's token metrics, such as `total_tokens`

Two time columns, a set of dimension columns and a set of metric columns therefore cover it. One detail matters for the time columns: a row's `starting_at` is the start of its time bucket when `time_bucket_width` is set, and otherwise the requested `starting_at` rounded down to the hour.